**Inherited a TypeScript app on `AnthropicVertex`, with model IDs that contain `@`. In what order do I move it to Claude Models on Google Cloud (Anthropic managed)?**

Check data-location needs before anything else, because Vertex AI's regional and multi-region endpoints have no counterpart there. Then:

1. Complete the first-time setup (Marketplace subscription, two services to enable, an Anthropic organization).
2. Grant `roles/claude.user` on the project to the calling identity.
3. Replace the client. The new one is in beta:

```ts
import { AnthropicGoogleCloud } from "@anthropic-ai/google-cloud-sdk";
const client = new AnthropicGoogleCloud();
```

4. Set `ANTHROPIC_GOOGLE_CLOUD_PROJECT` and `ANTHROPIC_GOOGLE_CLOUD_WORKSPACE_ID` (the workspace ID starts with `wrkspc_`).
5. In older model IDs, change the `@` before the date to a hyphen, so `<model>@<date>` becomes `<model>-<date>`. This platform uses the Claude API's model IDs.